Three files under `/mnt/user/data/` hold the figures that a restocking decision needs in Anthropic's StockPilot inventory workshop. Average daily sales, `avg_daily_sales`, is the 14-day mean of the `units_sold` column in `/mnt/user/data/sales_history.csv`. The `reorder_point` threshold comes from `/mnt/user/data/products.csv`. Stock on hand, `on_hand`, uses the most recent row for the product's SKU in `/mnt/user/data/stock_levels.csv`, with warehouses added together except when the task is warehouse-specific. These lookup instructions for Claude are set out in the reorder-policy skill.